A ferry operator runs one Slack workspace per route under an Enterprise Grid, with a weather-alerts channel shared among them. An engineer changes how Claude replies in that channel, gets a `409`, and later notices that the new behavior seems to be in effect anyway.

This is one of two exceptions in the Claude Tag API, a beta limited to Claude Enterprise organizations. Normally, after a `409` the API has made none of the changes that were requested. On a channel shared across workspaces of an Enterprise Grid, however, a change to the reply mode might have taken effect, so the engineer reads the channel to check its state. The other exception concerns channel setup: a setup request might have set the channel up despite the `409`, and in that case it returns `slack_channel_set_up_settings_conflict`.